**An annotated rubric for a Managed Agents outcome**

An outcome, in Claude Managed Agents, pairs a task description with a rubric. The harness that runs the session scores every iteration against that rubric, and the agent keeps revising until the work passes. This is the default way to begin a session whose job is a single checkable deliverable, such as a report, an artifact or a PR. The `user.define_outcome` event replaces `user.message` at kickoff, and the two are never sent together.

A text rubric can be a plain Markdown list. This starter, meant to be tuned, suits a pricing report:

```python
STARTER_RUBRIC = """# Report rubric - starter, tune the criteria
- Output is a single `report.md` in /mnt/session/outputs/
- Every claim cites a source URL
- Includes a summary table with one row per competitor
- Prices are current as of the run date and each row says where it was read from
- No placeholder text, TODOs, or empty sections remain
"""
```

Line by line:

- **Location.** One file name and one directory settle what is being graded.
- **Citations.** A claim has a URL or lacks one.
- **Structure.** Table rows can be counted against competitors.
- **Freshness.** The run date is the reference, and every row must name where its price came from.
- **Completeness.** Leftover scaffolding fails the draft.

The Python SDK sends the rubric to an existing session like this:

```python
client.beta.sessions.events.send(
    session_id=session.id,
    events=[
        {
            "type": "user.define_outcome",
            "description": "Write a competitor-pricing report as report.md",
            "rubric": {"type": "text", "content": STARTER_RUBRIC},
            "max_iterations": 5,
        }
    ],
)
```

Omitting `max_iterations` is allowed and yields 3; the highest accepted value is 20. Because this rubric demands current prices, the agent also needs `web_search` and `web_fetch` enabled.